**A clean script run isn't a complete audit**

Your script read all pages of the Slack workspace, channel, Bundle and target lists and found no violations. That result covers only what the Claude Tag API returns. A Bundle (a named set of access) attached to your Slack defaults wouldn't appear among targets, and a channel that isn't set up wouldn't appear among channels. Before reporting that the organization meets its policy, open claude.ai and review the access and channels left out. The API is in beta for Claude Enterprise only.